Company fit from Apollo or Clay is metered, and Anthropic's Small Business plugin asks about it once when building a call list. It is one of three additions to that workflow, alongside calendar blocks from Google Calendar and email context from Gmail or Microsoft 365. None of these is the starting condition, which is a HubSpot connection, and the command is `/call-list`.